A workflow line such as `anthropic_api_key: "sk-ant-..."` exposes the Anthropic API key, because the key is hardcoded in a file committed to the repository. The correct form pulls the value from a GitHub Actions secret instead. This rule comes from the security best practices in the Claude Code Base Action README, which say that API keys should never be committed directly and that GitHub Actions secrets should always be used.

```yaml
anthropic_api_key: ${{ secrets.ANTHROPIC_API_KEY }}
```